**`evaluated_permission` on `agent.custom_tool_use` events (Claude Managed Agents, Ruby)**

`evaluated_permission` on an `agent.custom_tool_use` event is the field a Ruby client inspects before it executes a custom tool for a Managed Agents (beta) session. A value of `ask` requires confirmation first, and the tool runs only afterwards. A value of `deny` rules out two things: running the tool, and answering the call with a `user.custom_tool_result`, the event that normally returns a custom tool's output.